**How to get the code-modernization pane on screen, and off again**

The code-modernization plugin for Claude Code can draw a live progress pane beside the transcript. The pane is in early access and rests on Claude Code's function hooks, which are off by default, so start Claude Code with the flag:

```sh
CLAUDE_CODE_ENABLE_FUNCTION_HOOKS=1 claude
```

1. **Let it open by itself.** Three conditions have to hold together: the fullscreen layout is in use, the terminal is 144 columns wide or wider, and the workspace contains an `analysis/` directory.
2. **Close it.** Press **hide**, the button at the top of the pane.
3. **Bring it back.** While the pane is off screen, a single row above the prompt summarises where the workspace stands and offers a **show pane** button. The row appears both after you hide the pane and when the pane is held back because the terminal is under 144 columns. Pressing the button seats the pane whatever the width.
4. **Use the keyboard instead.** `/modernize-panel` shows or hides the pane just as the buttons do. It also brings up the pane for a legacy tree that nothing has analysed yet. If the workspace has nothing to show, the pane says that and names the one command to type, `/code-modernization:modernize`.
5. **Change the default.** The `panel` option controls automatic opening. With the value `command`, the pane opens only on request. With `off`, there is neither a pane nor a bar.